**We're staying on Claude Opus 4.5 to save money, since older models are cheaper. Right?**

Per token, the older model costs more in this case. Claude Opus 4.5 has a base price of $5 per million input tokens and $25 per million output tokens. Its recommended replacement, Claude Opus 5.6, charges $4 for input and $20 for output per million tokens. Compare actual token counts too, because Claude Opus 4.5 predates the current tokenizer introduced with Claude Opus 4.7, which fits fewer words into the same number of tokens.

For a discount on Claude Opus 4.5 itself, look at the Batch API: its requests are 50% off on both input and output, which works out to $2.50 and $12.50 per million tokens.